**Q: I assumed the URI of an MCP-served skill is arbitrary, and that I have to parse the YAML frontmatter to find out what the skill is called. Right?**

That isn't necessary under SEP-2640, the Model Context Protocol (MCP) Skills Extension proposal (created 2026-04-23, Final). In `skill://<skill-path>/<file-path>`, the last segment of `<skill-path>`, the path locating the skill's directory, MUST equal the `name` declared in the skill's `SKILL.md` frontmatter. The requirement mirrors the Agent Skills specification's rule that `name` matches the parent directory name.

Because of this, the URI alone always gives you the skill's name. From `skill://acme/billing/refunds/SKILL.md` you know the name is `refunds` without opening the file. Server authors should read it the other way too: a skill declaring `name: refunds` must have a path ending in `refunds`.